`Store.transaction()` in tinyshop, the sample shop service in Anthropic's claude-cookbooks repository, must be all or nothing according to the sample's `RULES.md`. When work inside it fails, every table is as it was before, and the metrics counters are the one exception. The rules under the same "Stock" heading also say that stock never goes below zero, that cancelling an order gives back what it had reserved, and that saving the store and loading it gives the same shop.